A plant-care advice app keeps long conversations with gardeners. Its developer wants to know whether shallower reasoning would be cheaper, so she opens one conversation, asks five questions, dials the setting down, and asks five more. The cost meter jumps right after the switch, which seems backwards.

The jump comes from the prompt cache, the stored request prefix that makes repeated input cheaper on the Claude API. Changing top-level effort (`output_config.effort`) in the middle of a session invalidates that cache, so the second level is charged for a disruption that has nothing to do with its reasoning depth, and the comparison is distorted. She should give each effort level its own session: start a fresh one at `medium` and leave it there, then start another at `low`, and compare cost and quality between the two.